Take a prompt template that has just been trimmed, where the goal is to learn how many Claude tokens the trimming saved. The procedure is to count the original, count the shortened version in a second request, and subtract. The subtraction happens in the developer's own code, using the `input_tokens` value of each response and the inference model ID in both requests. Two requests are needed because the Claude API's `count_tokens` endpoint is stateless.